**Client secret and Client secret helper script**

**Client secret** and **Client secret helper script** are the two Enterprise Admin Console fields that supply an OAuth client secret to a Claude Desktop managed MCP server whose identity provider requires one. **Client secret** is meant for a Google Desktop-app client and takes a value beginning `GOCSPX-`. **Client secret helper script** works with any identity provider and takes the full path of a script on the device that prints the secret. Fill in only one of them. If a configuration file sets both, Claude Desktop uses the script. Either field also requires **Authorization server**.